`client.messages.create` in the Anthropic TypeScript SDK sends a Messages request to the Claude API. It is awaited and takes one object with `model`, `max_tokens` and `messages`. The client comes from `new Anthropic()`, using the default import of `@anthropic-ai/sdk`. The result's `content` is a sequence of blocks, and the code logs `block.text` for each block whose `type` is `"text"`.

```typescript
import Anthropic from "@anthropic-ai/sdk";

const client = new Anthropic();

const message = await client.messages.create({
  model: "claude-opus-5-6",
  max_tokens: 1000,
  messages: [
    {
      role: "user",
      content: "What should I search for to find the latest developments in renewable energy?"
    }
  ]
});

for (const block of message.content) {
  if (block.type === "text") {
    console.log(block.text);
  }
}
```